Under the Resumable Messages beta of the Claude Messages API, one turn can span several requests, and a paused turn is carried forward by its resumption token. This applies to `pause_turn`, the stop reason returned when the server-side loop that runs server tools reaches its iteration limit. Include the token in the continuation. If that request enables Resumable Messages but supplies no token, the API can answer with a 400 error.